To make a fitness coaching chat feel alive, a front-end developer waits for the agent's whole workout plan and then replays it letter by letter with a timer. The animation is fake, and it starts only after the long wait is over. The coach runs on Claude Managed Agents.

Event deltas replace the trick. Added to session event streams on June 30, 2026, they preview an agent message's text while it is being generated. They are opt-in, through the `event_deltas[]` query parameter on the stream endpoint:

```
GET /v1/sessions/{session_id}/events/stream
```

With the parameter set, the stream delivered two preview event types, `event_start` and `event_delta`, ahead of the complete `agent.message` event. The chat window can render the previewed text as it comes in and then display the finished plan from `agent.message` once that event arrives.